Project Glasswing is a limited access program that Anthropic launched in 2026 for defenders of the world's critical infrastructure. Anthropic said it built the program to give defenders a specific capability first: examining their own systems the way a skilled attacker would, with models that have the capabilities of Claude Mythos. In Anthropic's description, that examination traces how code, configuration, and legacy components interact. The company stated this purpose in an article dated October 6, 2026 about two participants, Comcast and Booz Allen.